The Chat SDK × Claude Managed Agents quickstart, a browser research analyst in anthropics/claude-quickstarts, is started with two npm scripts. `npm run setup` provisions the Managed Agents agent and is needed only once. `npm run dev` runs the server, after which the chat is available by opening `http://localhost:3000` in a browser.

```
npm run setup
npm run dev
```